# Worked Example: A Parameter Sweep with design-space-explore

Suppose an engineer has a part open in Autodesk Fusion and asks the `design-space-explore` skill, from Anthropic's Claude for Manufacturing plugin, to vary five parameters at five values each. The scenario is hypothetical, and the rules applied to it are the skill's own.

**Confirming the plan.** Five parameters at five values give 3,125 combinations. The skill's approval gate holds that nothing generates until the engineer confirms the variant plan, meaning the parameters, the ranges and the resulting count. The skill calls this its "one real chance to prevent a runaway job," because a live CAD connection produces 3,000 low-value variants exactly as easily as 30 good ones. The engineer sees the count, narrows the plan and gives an explicit yes.

**Running the batch.** CAD operations are slow, so generation is handled as a long-running batch with progress reports, not as one blocking call. At the extreme of one range, a variant's geometry fails to regenerate. The skill regards this as expected: the failure is reported for that variant and the batch continues.

**Capturing properties.** Each variant's parameter values, mass, volume and bounding box are recorded, along with anything else the model computed. Another variant returns no mass reading. Its mass is left absent, since a zero would treat an unmeasured part as massless and let it win a lower-is-better weight criterion outright.

**Writing the manifest.** The variant manifest, the handoff record with one row per variant, still lists the variant that failed, as it would any skipped one. Removing the row would make it look as though nobody had considered that design, and the trade study would then understate the design space explored.